Eligibility for HIPAA readiness and for zero data retention under Claude Platform data residency is tied to a specific kind of call. HIPAA status is simply eligible, while zero data retention comes with a qualifier: Covered Models are subject to restrictions. The call these statuses describe is a Messages API request to `/v1/messages` that carries `inference_geo`, the parameter setting the geography of inference.